**Q: I run my little practice on spreadsheets and a Dropbox folder, nothing fancy. I assume the claude-for-legal litigation setup expects something like Clio, so my answer won't fit?**

It fits. When the `/cold-start-interview` skill in Anthropic's litigation-legal plugin asks a solo lawyer about case management software, its list includes Clio, MyCase, PracticePanther, Smokeball and Rocket Matter, but also paper files, spreadsheets and "other." A separate question asks where matter documents actually live, and the options are Google Drive, Dropbox, OneDrive, the local filesystem or the case-management tool's own storage. Spreadsheets for case management and Dropbox for documents are both among the listed answers.